**`role_ids` in `anthropic_rbac_group`**

`role_ids` is a read-only attribute of the `anthropic_rbac_group` data source in the Anthropic Terraform provider (public beta). It lists the IDs of the RBAC Roles attached to an RBAC Group, where RBAC stands for role-based access control. Its type is a list of strings:

```
role_ids (List of String)
```

Role attachment is managed in the admin settings and is read-only on this API, so the attribute reports attachments without offering a way to change them.